**Reading the three outcomes of a sandbox reachability probe**

A sandbox pod in self-hosted Claude Managed Agents on Kubernetes refuses to start when it can connect to an address that should be blocked. Operators using the `closed` or `gateway` egress mode probe each address and port that their mode checks before they upgrade. There are three possible results. Printed `reachable`: the startup check would fail. An exit code from `kubectl` and nothing else: the address is blocked. A complaint about the pod or about `nc`: the test never ran.

The probe is `nc`, run in a live sandbox that hasn't yet executed a session's command. This example tests NodeLocal DNSCache:

```bash
kubectl -n cma exec <pod-name> -c worker -- nc -z -w 3 169.254.20.10 53 && echo reachable
```